An image, a text of coordinates, or a brief acknowledgment: these are the three kinds of content an application returns for successful actions of the Claude API's computer use toolset, `computer_toolset_20260801`. The acknowledgment, such as `[{"type": "text", "text": "OK"}]`, covers most actions, including `type` and `left_click`. Coordinates written as text answer `cursor_position`. An image block like the following is required for only two actions:

```json
{
  "type": "image",
  "source": { "type": "base64", "media_type": "image/png", "data": "iVBORw0KGgo..." }
}
```

Those two are `screenshot` and `zoom`.